"Do not tell the counterparty we'll sign." That instruction ends the report for an NDA that must stop for legal, together with directions to keep it out of the CLM (contract lifecycle management) or approvals workflow and to send it to the general counsel or named escalation person. Above it, every critical issue is quoted exactly, tied to its risk and the violated playbook position, rated, and given a response:

```markdown
   Recommended response: [use our paper instead | push back with specific language | walk]
```

This is the RED template of nda-review, in Anthropic's commercial-legal plugin (claude-for-legal repository).